**Items the memory migration copy skips**

The memory migration copy, which Anthropic enables per organization to bring memory word for word from Claude Desktop on a cloud provider into Claude Enterprise, omits several things. It skips the user's **Instructions for Claude**. It skips a note whose name matches one already in Claude Enterprise on that computer. It also skips memory that Claude can't confirm belongs to the organization, and the memory of any project whose memory Claude Desktop has already begun moving to the user's Claude account. Other items can be left out too.